Commercial success, long-felt need, failure of others, industry praise and copying are grouped under one label in §103 obviousness analysis: secondary considerations. All five are named as items to flag when a patent invalidity chart is drafted, with *Graham v. John Deere Co.*, 383 U.S. 1 (1966) as the supporting citation. The list belongs to Step 6, the invalidity thresholds, of the `/claim-chart` skill that Anthropic includes in the litigation-legal plugin of claude-for-legal.